The `console` section may appear only once in the settings file of a self-hosted Claude Managed Agents server. With two `console` sections, the server doesn't start. This matters during email setup, which adds `console.url`, the address that alert emails link to. If the file already has a `console` section, put `url` inside it and don't create a second one.

```yaml
console:
  url: https://cma.example.com
```